The `model` query parameter on the Claude Rate Limits API endpoint `/v1/organizations/rate_limits` must match a rate limit group, meaning a set of models that share limits. If the string matches no group, the endpoint responds with a 404 error instead of an entry. Every model that the organization has access to does match its group, so a lookup for an accessible model returns that model's entry.